**How long a self-hosted poll waits for work**

Left at its default, each poll of the work queue holds for up to 999 milliseconds when you use the SDK work poller with self-hosted sandboxes in Claude Managed Agents (beta). That default is also the ceiling: the wait can be as short as 1 millisecond and no longer than 999. You don't need to reissue polls yourself, because the helper starts the next one on its own. To shorten the wait, set `block_ms` on Python's `work.poller()`, `blockMs` on TypeScript's `new WorkPoller()`, or `BlockMs` on Go's `environments.NewWorkPoller()`.